Four request settings conflict with on-demand compaction (Claude API beta `compact-2026-09-04`), and they differ in reach. `output_config.format`, `stop_sequences`, and a `tool_choice` of type `any` or `tool` each get the compaction request itself rejected. `output_config.task_budget.remaining` has the wider ban: it produces a 400 on the compaction request and also on every request that carries the `compaction` block, the signed summary that the feature returns.